**SIGTERM in Claude Code print/SDK mode**

SIGTERM, the termination signal sent to a process, was handled differently in Claude Code's print/SDK mode starting with version 2.1.236 on August 19, 2026. Claude Code stopped recording an interrupted turn or synthetic tool denials before exiting. Two behaviors stayed the same: commands that are running are still terminated, and the process still exits with code 143.